**Q: Which words in our records put a machine on the morning-plant-pulse lockout list?**

The engine of the morning-plant-pulse skill in the Claude for Manufacturing plugin lists a machine for lockout when a stop, maintenance order or diagnosis record says that it seized. "Crash" and "locked up" also count on maintenance orders and diagnoses. Those two, along with "jam", "stuck", "froze" and "locked", count on an open repair order, an open stop or a stop of an hour or more.

Some fields get a narrower search. Columns that name a line, cell, site, customer or product, and bare part numbers, are searched only for "seized".